# Troubleshooting: Claude breaks rules that the prompt stated clearly

**Applies to:** content generation with the Claude API using long prompts that carry many constraints.

## Symptom

You ask Claude for a technical article and list your rules. The article must not mention that an AI wrote it, must contain no emojis, must skip clichéd or overly casual language, and must keep a professional, technical tone. The draft that comes back still has emojis, refers to AI authorship, or sounds unprofessional.

## Cause

Clear wording does not guarantee that every rule is followed. In a single request, Claude has to create the content and adhere to the constraints at the same time, and some rules might be violated.

## Fix

Stop fighting with the one massive prompt and use a two-step chaining workflow, which is a sequence of requests where the second builds on the output of the first.

1. Send the initial prompt and accept that the draft might not be perfect.
2. Send a follow-up request that includes the article Claude just wrote, together with revision instructions aimed at the specific problems.

The follow-up can use this wording, with the draft placed beneath it:

```
Revise the article provided below. Follow these steps to rewrite the article: 1. Identify any location where the text identifies the author as an AI and remove them 2. Find and remove all emojis 3. Locate any cringey writing and replace it with text that would be written by a technical writer
```

## Why the fix works

The article already exists when the second request arrives. Claude can give all its attention to revising, without balancing content creation against constraint adherence.